**When an OpenShell proposal escalates to review**

An agent whose proposal went to human review should first check whether the host really needs a credentialed binary. For a GET of public content it often does not, and moving to a different host or dropping the credential dependency makes the prover's finding go away. A credentialed mutation is different: escalation is intended, so the agent submits a narrow rule and waits. Proposals with zero of the prover's four findings, like L7 rules for CDN content, schema URLs or public API discovery on hosts with no credential in scope, are the ones that NVIDIA OpenShell's `auto` mode approves, per its v0.1.2 policy advisor guide.